**`allowedHttpHookUrls` in the Agent SDK**

`allowedHttpHookUrls`, the array of URL patterns that limits what Claude Code's HTTP hooks can target, has to go through the right Agent SDK option. If the list has entries and you pass it in the `managedSettings` option, Claude Code ignores it. Pass it in the SDK's `settings` option instead. The key itself looks like this:

```json
{
  "allowedHttpHookUrls": ["https://hooks.example.com/*", "http://localhost:*"]
}
```